Customer-managed encryption keys (CMEK) on AWS KMS depend on three organization-level conditions being met before setup begins. CMEK itself has to be turned on for the organization, the Compliance API has to be on, and Anthropic has to have approved the organization for Access Transparency. The role of the person doing the work in Claude matters as well: Organization Admin on Claude Platform, and Owner or Primary Owner on Claude Enterprise.